Condition 5 of the SIL Open Font License 1.1 requires the Font Software, the files released under the license, to be distributed entirely under that license and under no other. It applies whether the files are modified or unmodified and whether they are distributed in part or in whole. Documents created using the Font Software are outside this requirement. The license text appears in THIRD_PARTY_NOTICES.md in Anthropic's anthropics/skills repository.